The HR analytics developer at a grocery cooperative on Claude Enterprise has one cost total per person and is asked which Claude products those totals come from. Her Python script calls the legacy `client.beta.organization.analytics.user_cost_report.list(starting_at=..., ending_at=..., limit=100)` and reads `row.actor.user_id` and `row.amount`.

The cost endpoint of the beta Usage and Cost Analytics API can group by person and product at once. The actor moves under `row.group`, and the amount moves under `row.cost`:

```python
client = anthropic.Anthropic()

rows = client.beta.organization.analytics.cost.list(
    starting_at="2026-08-01T00:00:00Z",
    ending_at="2026-09-01T00:00:00Z",
    actor_types=["user_actor"],
    group_by=["actor", "product"],
    limit=100,
)

for row in rows:
    actor = row.group.actor
    if actor is not None and actor.type == "user_actor":
        print(f"{actor.user_id} {row.group.product}: {row.cost.amount}")
```

The `if` guard confirms that the actor is present and is a user before `user_id` is read. The SDK adds the beta header and fetches further pages.